A site safety check is part of the built-in browser in Claude Desktop on third-party (3P), and it needs `releases.claude.com`. That host also serves the update feed when `updateViaUpdatesHost` is `true`, but the browser's requirement is a separate one. Administrators add `releases.claude.com` to the perimeter firewall allowlist for the safety check once the browser is turned on, which happens by setting `builtinBrowserEnabled` to `true`.